Whenever a draft of her shop's product listings disappoints, Ingrid types "try again" and hopes for better. After a couple of attempts she settles for whatever she has.

The Refine step of the Description-Discernment loop, taught in Claude Academy's AI Fluency course, replaces that habit with three actions. She gives Claude feedback on what worked and what didn't. She clarifies or adjusts her description, meaning her statement of what she needs, where that is required. She then requests iterations until she is satisfied with the result. In practice Ingrid might write: "The opening line and the materials list work. The tone is too formal for my customers. I didn't mention that each listing should stay under 60 words. Please revise." Refine builds on the Discern step before it, where she evaluated what Claude returned.